To see what the daily-brief agent would write without having it post to Slack, a dry run is available in the quickstart from anthropics/claude-quickstarts, a Claude Managed Agents scheduled deployment. During a dry run the agent prints the brief and posts nothing. It takes one edit in `deployment.md`: in the `resources` entry for `./memory_store_state.yaml`, the store that holds the agent's state, change `access: read_write` to `access: read_only`. A comment on that line records the option:

```yaml
    access: read_write # set to read_only for a dry run: the agent then posts nothing and prints the brief
```